Four documents make up a differentiated math lesson: one plan written for the teacher that spans every level, and three worksheets meant for students alone. The arrangement to avoid is a separate document per level in which notes for the teacher sit alongside the problems for students, a pattern treated as a failure mode that Claude should never produce. This requirement is rule R1 (output structure) in `references/math.md`, the math reference of the `k12-lesson-differentiation` skill in Anthropic's k12-teacher-skills repository.